chart_13 Operating Metrics and chart_14 Scenario Comparison are required charts in Task 4 (Chart Generation) of the initiating-coverage skill, found in `anthropics/financial-services`, and both take their data from the financial model built in Task 2. chart_13 is not tied to a single tab: it pulls from several, namely the Income Statement and Cash Flow tabs. chart_14 comes from the Scenarios tab, which holds the model's Bull, Base and Bear cases.